**Running sessions on Perforce or tarball sources**

Code that lives in Perforce or arrives as an unpacked tarball has no `.git`, yet a Claude Code self-hosted runner looks for one in `CLAUDE_RUNNER_CHECKOUT_PATH` once the `checkout` hook, its replaceable clone step, has finished. Such trees also can't use git-based flows, including creating the working branch and pushing results, so a `post-session` hook has to export what the session produced. To bypass the `.git` check in a self-hosted environment (public beta, Team and Enterprise plans), put `CLAUDE_RUNNER_SKIP_GIT_VERIFY=1` in the runner's environment.